A site reliability engineer at a logistics company wants Claude to help her look into her team's Grafana Cloud monitoring, but she does not want to install and maintain another piece of software on her work laptop. The Grafana Cloud plugin in the Claude plugin marketplace fits that constraint. Its listing describes it as a "Hosted MCP server for AI-assisted Grafana Cloud observability — no local installation required." An MCP server is the service that Claude connects to here, and because this one is hosted, she has nothing to install on her own machine. To get it, she opens the Grafana Cloud listing at https://claude.com/marketplace/plugins/grafana-cloud-mcp and selects "Add to Claude", which opens in a new tab.